**I'm new to this. I turned on automatic conversation summarizing in the Claude Messages API. Where does the summary show up?**

It arrives inside the assistant response itself. With threshold compaction (beta, enabled by the `compact-2026-01-12` header and a `compact_20260112` edit), a request that reaches the input token trigger returns a `compaction` block as the first item of `content`. That block's own `content` field holds the summary text, and ordinary blocks such as `text` come after it:

```json
{
  "content": [
    {
      "type": "compaction",
      "content": "Summary of the conversation: The user requested help building a web scraper..."
    },
    {
      "type": "text",
      "text": "Based on our conversation so far..."
    }
  ]
}
```

If you set `pause_after_compaction` to `true`, the paused response carries only the `compaction` block.